Limiting where a Claude browser agent can go, or requiring a sign-off before an action runs, is handled before a call ever reaches your driver (the code that operates the browser or desktop). In the beta browser and computer toolsets of Anthropic's Python and TypeScript SDKs, you configure checks and the SDK enforces them, withholding from the driver any call that fails. For the first need you can set a URL policy for `navigate`, and for the second an approval callback.